Each night, a car-parts marketplace rewrites thousands of seller listings with Claude, while its support agents use the same model by day to draft replies. The lead developer wants the two jobs configured and throttled independently and is considering a home-made queue to keep them apart.

Claude in Microsoft Foundry handles this with deployments, the named model instances that the API calls. The same Claude model can be deployed more than once under different names to manage separate configurations or rate limits. The team might create `listings-batch` and `support-drafts`, and each service then passes its own deployment name in the `model` parameter.

Those names should be agreed before anyone selects **Deploy**. The **Deployment name** field starts with the model ID and can be customized during setup, but it cannot be changed after the deployment is created.